**Prompt caching wasn't on when these conversations began. Too late to add it without invalidating thinking?**

It isn't too late. Preserved thinking is the Claude API's verification of `thinking` blocks that you send back, and its prefix check looks for changes in the conversation before each block. The `cache_control` markers that set prompt-cache breakpoints are not among the things it compares.

You can attach a marker to content that was first sent without one, relocate it on a later request, or take it off again, anywhere in the request, and the thinking blocks remain valid. Just confirm that the code inserting the markers leaves the actual content of messages and tool definitions as it was.